Staff at a Portuguese publishing house have asked their rights officer, Duarte, to raise a concern with Anthropic that falls under the EU AI Act Code of Practice. The only channel Duarte knows is the notice for reporting a Claude user who is infringing a copyright, and he is considering squeezing his concern into that.

Anthropic points rightsholders like Duarte's employer to a different form. Rightsholders with concerns under the EU AI Act Code of Practice can use Anthropic's Code of Practice complaints form, which is found on Anthropic's EU point of contact page. Duarte should go to that page and use the complaints form there. If the publisher later believes that a specific person using Claude is infringing one of its works, that is the case for a copyright infringement notice, submitted by online form or by mail to Anthropic's Copyright Agent.